Devon is puzzled. He excluded Docker Compose from Claude Code's Bash sandbox with this entry in `~/.claude/settings.json`:

```json
{
  "sandbox": {
    "excludedCommands": ["docker compose *"]
  }
}
```

Most of the time it works. But when Claude runs one step and then Compose on the same line, joined by `&&`, the Compose part fails the way it did before he added the setting.

The `sandbox.excludedCommands` list, which sends matching commands outside the sandbox, doesn't catch every form of a command. Certain forms of a matching command can remain sandboxed, and a command chained after another one with `&&` is such a case. His pattern isn't broken, and widening it isn't the answer, since patterns should stay as narrow as the program allows. Devon asks Claude to issue the `docker compose` command on its own instead of after `&&`.